**My Claude Code self-hosted runner won't start, and my egress proxy never even sees a request. I only passed `--proxy-authorization-file`. What's wrong?**

The runner validates its proxy-authorization settings before it contacts your proxy or the control plane, so a conflict stops it that early. Two conflicts are worth checking first.

Setting both `--proxy-authorization-command` and `--proxy-authorization-file` is refused, and one flag plus the other flag's environment variable counts as both. Look for a leftover variable for the command flag in the runner's environment.

Either flag alongside `--nested-model-access` is refused too. Drop the proxy-authorization flag, or turn off `--nested-model-access`.

The proxy-authorization flags need Claude Code v2.1.238 or later, and self-hosted environments are in public beta on Team and Enterprise plans.